An agent that reconciles a retailer's supplier invoices runs for hours, and its developer has queued up changes to apply "at some point" in the session. Each would invalidate the Claude prompt cache, so timing matters.

The best moment is a natural break, for example the first request after a compaction, which stops a long loop from carrying its whole history forward.

One exception overrides the timing advice. Some Claude models run the prefix check, and on those models a request that edits the system prompt or `tools` can get a 400 error even at such a break. Waiting for the compaction doesn't make those two edits safe. The developer should send new instructions and tool changes in `messages` instead, where the platform supports that, and save the post-compaction slot for the other cache-invalidating changes.